**What's the string with dots in the middle that shows up after enabling a Claude API key? Did my output get cut off?**

Nothing was cut off. That string is the `partial_key_hint` field of the `APIKey` object, and it presents the key in shortened form. In the example response for the Claude API's Enable API Key endpoint, `POST /v1/organizations/api_keys/{api_key_id}/enable`, it looks like this:

```json
"partial_key_hint": "sk-ant-api03-R2D...igAA"
```

The example value opens with `sk-ant-api03-R2D`, has three dots in the middle, and closes with `igAA`. It is a separate field from the key's `id`, which in the same example is `apikey_01BcDeFgHjKmNpQrStUvWxYz`. The ID is what the endpoint expects as its `api_key_id` path parameter.